Greeting card verses rarely need deliberation, so a print shop's developer switched reasoning off on Claude Opus 5 (`claude-opus-5`). Now she is considering a newer Opus model and wonders whether the switch carries over.

It doesn't. On Claude Opus 5, adaptive thinking (Claude determining when and how much to think) applies when the `thinking` parameter is omitted, and a request at `high` effort or below can turn it off:

```json
{
  "model": "claude-opus-5",
  "max_tokens": 1024,
  "thinking": {"type": "disabled"},
  "output_config": {"effort": "low"},
  "messages": [{"role": "user", "content": "Write a four-line retirement verse."}]
}
```

Claude Opus 5.5 (`claude-opus-5-5`) and Claude Opus 5.6 (`claude-opus-5-6`) keep adaptive thinking on at all times. After moving to either one, she removes the `disabled` setting and relies on `effort` in `output_config`, where `low` is the level with the least thinking.